Reading through the system prompt of his Claude-powered travel-booking agent, a developer finds outdated instructions everywhere. He concludes that this clutter explains the high cost per run and promises his manager a saving once it is deleted.

His review is a prompt audit, Step 1 of an eval-driven cost-reduction search. An audit shows what is wrong with a prompt. Only measurement shows what that wrongness costs, and the answer can be nothing. In one measured case an opener that audited as an obvious cost win saved no money after cleanup, because per-run cost was bound by turn count and context growth.

Before promising anything, he should freeze the model, name a cost bar that the cleaned prompt must come in under, and run the cleaned version on his eval. The search should not assume that the prompt is where the cost lives until those numbers say so.